On Windows, preparing a place for the files of a local MCP tunnel test (Claude Platform, research preview) takes four PowerShell lines. They create a folder with `config` and `data` inside, enter it, and store the Domain and Token copied from the Claude Console:

```powershell
New-Item -ItemType Directory -Force -Path mcp-tunnel/config, mcp-tunnel/data | Out-Null
Set-Location mcp-tunnel
$env:TUNNEL_DOMAIN = "YOUR_TUNNEL_DOMAIN_HERE"
$env:TUNNEL_TOKEN  = "eyJ..."
```

The bash equivalent on macOS and Linux is `mkdir -p mcp-tunnel/{config,data}` plus `export` for `TUNNEL_DOMAIN` and `TUNNEL_TOKEN`. Either way, the quickstart's working folder is named `mcp-tunnel`.